404 and 401 are the Claude API status codes for two simple mistakes. A typo in the model ID yields the 404, `not_found_error`, and a valid ID looks like this:

```json
{"model": "claude-opus-5-6"}
```

The 401, `authentication_error`, can follow from writing an API key into code, where it may leak. Keeping the key in an environment variable such as `ANTHROPIC_API_KEY` avoids that. Neither status is retryable, so the request or the credential has to be corrected first.